**`replaceExclusions: true` in Anthropic Sandbox Runtime on Windows**

`replaceExclusions: true`, spelled `--replace-excludes` on the command line, makes the list of exclusions given to a run of the Windows profile read grant the whole added list. Without it, Anthropic Sandbox Runtime (srt, Windows support in alpha) keeps earlier additions: persistent exclusions are recorded with the grant and stay excluded on later runs that do not name them. The option affects added exclusions only, since nothing removes a built-in exclusion.

```
srt-win profile grant --exclude <path> --replace-excludes
```